Adspirer Social Ads builds campaigns as well as reporting on them, according to its Claude marketplace listing. On Meta it can build image, video, carousel and Advantage+ catalog campaigns; on TikTok it builds video campaigns. The listing attaches two conditions: "New campaigns are created paused, and every spend change needs your approval."